A woman who runs a small bakery keeps her books in QuickBooks and pays an outside accountant to look after them. She wonders whether she and the accountant could each get help with the bookkeeping from Claude, even though their jobs differ.

Anthropic launched two plugins for this pairing on December 8, 2026. Both were built in partnership with Intuit for small business owners and the accountants who serve them. The first, QuickBooks in Claude, is for the owner, who can ask Claude to categorize transactions, reconcile accounts, manage bills, and draft reminders for overdue invoices. The second, Intuit Accountant Suite, launched in beta and is for the accountant, who can manage all clients' books in one place. The baker would install QuickBooks in Claude, and her accountant would use Intuit Accountant Suite.